User profile linking, the step in which an end customer connects a Claude Platform user profile to their own Anthropic organization in the Verification Portal, sends nothing back to the platform. The portal does not return the customer to the product. Anthropic does not inform the platform that the link was made, and the user profile contains no field recording it. For that reason, the platform's own interface tells the customer to come back once they are done.